Into the repository went a file named `what-actually-ran.md`, holding the plan that an agent had printed after producing planting advice for several hundred farm plots. The agritech developer treated it as ground truth, and the filename claims too much.

In Claude Managed Agents (beta), a dynamic workflow is written by the agent and drives a run made of phases. When asked to print it, the agent writes the text out again from its own context. The result is the agent's copy and not a record, and it should be labelled that way.

One check is available: compare the phase names in the printout with those in that same run's `workflow_run.created` event. The event cuts names to 64 characters, so a longer printed name is compared on its first 64. If the names don't match, she hasn't obtained the workflow and should work from the run's events and threads.